After each edit to his crossword-checking assistant, a puzzle-app developer pastes the new instructions into a spreadsheet row, next to a note about which model and abilities it had that day. The spreadsheet is a hand-built history of the assistant's definition.

Claude Managed Agents has an object for that definition: the agent config. It is versioned, and it is reusable, so the same config serves many sessions (a session is one run). It contains four things:

- **Tools**, such as the prebuilt toolset `agent_toolset_20260401`
- **Skills**, such as the prebuilt `pdf` skill when the job produces PDFs
- **Model**
- **System prompt**, the standing instructions

The sandbox where tools execute is not on that list. It belongs to a separate environment config, which several agents can reuse. Anthropic runs the agent loop for each session.